# Worked example: reading the messages from one Claude Agent SDK run

Suppose an application sends the prompt "Fix the failing tests in auth.ts" through the Claude Agent SDK, in Python or TypeScript, with partial messages left off. The run takes four turns, a turn being one pass through the agent loop.

At startup the SDK yields a `SystemMessage` with the session metadata. In turn 1, an `AssistantMessage` carries a `Bash` call that runs `npm test`. The SDK executes the command and yields a `UserMessage` with the output, which shows three failures. No person wrote that message: `UserMessage` follows every tool execution and contains the tool result sent back to Claude. The same type would appear if the application streamed user input in mid-loop.

In turn 2 Claude calls `Read` on `auth.ts` and `auth.test.ts`, which produces one `AssistantMessage` per call. Turn 3 brings an `Edit` call and a second `npm test`, and the tests pass. The last turn is text only: a final `AssistantMessage`, followed by the `ResultMessage` that closes the loop with the final text, token usage, cost and session ID. Its `subtype` and `is_error` fields tell success apart from failure or a reached limit.

Four of the five core message types appeared. The fifth, `StreamEvent`, was absent because partial messages were not enabled.

Different applications would read different parts of this run:

- A job that wants only the output, cost and outcome handles `ResultMessage`.
- A status view that lists `Bash`, `Read` and `Edit` as Claude calls them handles `AssistantMessage`.
- An interface that shows text as it is generated enables partial messages (`include_partial_messages` in Python, `includePartialMessages` in TypeScript) and handles `StreamEvent`.